To keep requests small, the developer of a theater box-office assistant sends Claude nothing but the seat-availability data after each lookup. The follow-up request carries neither the customer's question nor Claude's request for the lookup.

The Claude API expects a fuller continuation. Once the application has run its client tools (the functions it executes itself when Claude asks), the new request is built from three parts:

1. The original messages, including the customer's question about Saturday seats.
2. The assistant's response, which contains the `tool_use` blocks that asked for the lookup.
3. A user message containing the `tool_result` blocks with the lookup's output.

The results travel in a user message even though no customer typed them. If the next response again has `stop_reason: "tool_use"`, the application runs the newly requested tools and continues the conversation the same way.